Early archiving can happen to a thread of a workflow run in Claude Managed Agents (beta), where a workflow run is the execution of a program that an agent wrote to run many agents. The end of the run is the latest point at which the server archives a thread. It can do so sooner, once the thread returns its result or once the run finishes with it. A thread that is still running, or still waiting on your client, at that point gets stopped by the server first.